To see a name next to a Microsoft Purview label's GUID in the Compliance API, read file metadata or chat messages, because Activity Feed entries never include it. Even in those two places the name may be missing. Uploads from before December 9, 2026, lack it entirely, and some later files have no name stored inside them. When present, the name taken from the file appears as `label_name` on the label entry. Sensitivity labels are a beta for Claude Enterprise organizations.